**Q: I thought installing Claude Desktop on third-party (3P) was the last download. Why does our firewall log show it contacting `downloads.claude.ai`?**

Claude Desktop on 3P downloads two components from `downloads.claude.ai`: the VM workspace bundle and the Claude CLI binary, which is the agent helper. It does this whenever a device does not have the versions the app needs, so the traffic isn't limited to the moment of installation.

If those downloads fail, you can see messages such as **Couldn't download Claude's workspace** or **Couldn't download Claude Code**. Allow Claude Desktop itself, not only browsers, to reach that host. On a network that cannot allow these downloads, deploy the offline installer.